Archiving is what stops an idle thread from counting against a Claude Managed Agents (beta) session's thread allowance, since going idle alone does not release its place. Some threads never count: the primary thread, a workflow run's threads, and advisor consultation threads. All remaining child threads fall under the child thread limit, which is 25 at a time per session.